Before budget is reallocated, before underperformance is diagnosed, or before a new advertiser is onboarded, a Quora Ads account can be put through an audit. Automations.app provides a skill for that step in its Quora Ads Optimizer plugin in the Claude marketplace, and the skill is called `quora-ads-account-review`.